**Model Context Protocol (MCP)**

The Model Context Protocol, abbreviated MCP, enables language models like Claude to interact with external tools and data sources. It does this through standardization in three areas: protocols, transports, and message formats. MCP is implemented by servers and clients, and the transports carry messages between the two.